**Team convention: naming servers for the MCP connector on Claude Opus 5.6**

*Rule.* Every server that our services attach to Messages API requests through the MCP connector gets a short name built from ASCII letters, digits, hyphens and underscores. Names like `example-mcp` or `inventory_tools` work on Claude Opus 5.6 without changes.

*Reason.* Claude Opus 5.6 rejects some server names. Reusing a host and port as the name is one way to hit this: `localhost:8080` contains a colon and is refused.

*Exceptions.* Anyone who wants a name outside the rule sends a test request to Claude Opus 5.6 first. If the request fails, its 400 error spells out the naming rules.

*Renaming.* A name appears in up to three places, and the field names vary by SDK:

| API field | Java and PHP | C# | Go |
|---|---|---|---|
| `mcp_servers` | `mcpServers` | `McpServers` | `MCPServers` |
| `tools` | `tools` | `Tools` | `Tools` |
| `server_name` | `serverName` | `ServerName` | `ServerName` |

For conversations that start after the rename, edit the first two rows together: the server entry in `mcp_servers` and its mention in `tools`.

For a conversation that is already running, the third row matters as well. Each `mcp_tool_use` block in the history carries a `server_name`, and every block that is sent back needs the new value. This rewrite is an edit to earlier turns, and the service might need to drop the failing blocks.

*Searching.* Capitalization differs between C# (`McpServers`) and Go (`MCPServers`), so a case-sensitive search for one spelling misses the other.